Teams at Hana's fintech startup keep creating new plugin catalog repositories under the company's GitHub account, and she edits the Claude Code policy by hand each time. She tried `your-org/tools-*` as a shortcut, and it matched nothing.

She needs the owner wildcard in `strictKnownMarketplaces`, the managed settings allowlist of plugin marketplace sources:

```json
{
  "strictKnownMarketplaces": [
    { "source": "github", "repo": "your-org/*" }
  ]
}
```

This entry matches every repository under that owner and requires Claude Code v2.1.223 or later. The `*` must replace the whole repository name. Claude Code ignores partial forms such as `your-org/tools-*` and `*/plugins` as invalid, which explains her failed attempt.

On the allowlist, the wildcard is case-sensitive. It matches any `path` inside the repository unless the entry pins one. For `ref` it follows the exact-match rules, so an entry without `ref` doesn't cover a source with `ref: "main"`.